**Q: So once design-space-explore finishes the sweep, it analyzes the variants and tells me which design wins, correct?**

That is not its job. The `design-space-explore` skill in the Claude for Manufacturing plugin does not run analysis and decides nothing about the trade study. It delivers a handoff package with two parts. One is the variant manifest, which lists each CAD variant with its parameter values, computed properties and status. The other is a generation report covering what succeeded, what failed to regenerate and why, and what was skipped and why. An analysis tool or a person evaluates the package and returns results into it, and the `trade-study-report` skill then consumes it. That skill and the engineer own what happens next.